**A recovery step that the developer can't do alone**

Part of the repair after archiving a Linked billing app's operator service account is in the customers' hands. Each customer has to link again, using the user profile that already exists for them, and the back end then overwrites the old connection ID and OAuth tokens with the new ones. Because of this dependency, agree on a time with each customer first and only then start unlinking. In this beta feature on the Claude API, the person who relinks must hold the Admin or Billing role at that customer.